The internal template of the `status` skill, part of the legal-clinic plugin in Anthropic's anthropics/claude-for-legal repository, is addressed to the supervising professor and includes a part headed "Student's assessment" for strengths, concerns and strategic questions. Because that part is meant to show the student's own thinking, the template ends with this note:

```markdown
[AI-ASSISTED DRAFT — student should revise the assessment section especially;
that's your thinking, not a summary of notes]
```